Ctrl shortcuts in Claude Code's keybindings file, `~/.claude/keybindings.json`, take Latin characters as their key names. The rule holds even when the active keyboard layout types other characters, as a Cyrillic layout does. Someone who normally types in Russian still writes an entry such as `ctrl+w` or `ctrl+e` with the Latin letter:

```json
{
  "bindings": [
    {
      "context": "Chat",
      "bindings": {
        "ctrl+e": "chat:externalEditor"
      }
    }
  ]
}
```